Tomás teaches physics and writes a small Claude Code mod for his classes. His plan is a pane where a pendulum swings and students can interact with it using the mouse pointer. Text, buttons and fields cover labels and controls, but he needs a part of the pane that moves and responds to the pointer.

Among the interface elements a Claude Code mod can draw, `Client` fits this job. A `Client` is a region that a second file of the mod draws, and it exists for animation and pointer input. Tomás would write the drawing code for the pendulum in a second file of his mod and place a `Client` element where the pendulum belongs.

For a still picture, such as a diagram of the setup, the `Image` element draws a PNG or raw pixels instead. The props for both `Client` and `Image` are listed in the mod type declarations.